`references/ela.md`, the ELA (English language arts) reference of the `k12-lesson-differentiation` skill in Anthropic's anthropics/k12-teacher-skills repository, includes a copyright rule. The skill adapts an existing lesson into tiered versions, and the rule concerns that original lesson's student-facing text. Claude is told not to reproduce that text verbatim and to rewrite it as original content instead.